# Before and After Claude Code 2.1.232

The table compares everyday situations in Claude Code before version 2.1.232 with the behavior that release introduced.

| Situation | Before | With 2.1.232 |
|---|---|---|
| `/feedback` or `/bug` invoked while Claude is responding | Waited for the turn to finish | Opens immediately |
| `/code-review` at high, xhigh or max effort | Did not run in a background agent as the other levels did | Runs in a background agent like the other levels |
| Installing a newly published plugin with `/plugin install plugin@marketplace` | Needed a manual marketplace update | The marketplace is refreshed first |
| Resuming a conversation while another Claude Code on the same machine still has Remote Control | Silently took Remote Control away | Leaves it in place; the changelog says to run `/remote-control` there to move it |

Other changes in the release are easier to state as additions. Remote Control, which connects a session to other devices, keeps reconnecting for about 30 minutes after a network blip. Plugin marketplaces gained GitLab support: bare `gitlab.com` repo URLs, nested subgroups included, clone like `github.com` URLs.

Interactive sessions on a single machine hold unique names. A session that is started or renamed with a name already used by another live session gets a `name-word-word` variant, and the user is informed. The `/config` screen gained "Dialog expiry" and "Messages from your other sessions", where inbound cross-session messages are set to accept, hold or refuse.

For organizations with Fable access, Fable 5 returned as an advisor option in `/advisor`. Consent to usage credits is set up through `/model fable`.